**Q: Is Agent Skills still Anthropic's own thing, or did it get handed off to someone?**

It was handed off. In a changelog entry dated Oct 22, 2026, Anthropic announced that it had donated Agent Skills to the Agentic AI Foundation, a foundation under the Linux Foundation. Agent Skills is the open standard that gives agents specialized knowledge and workflows. Its basic unit is the skill, a folder containing a SKILL.md file that teaches an agent a task. The entry carried the title "Agent Skills moves to the Agentic AI Foundation," and its summary line read: "We donated the open standard to the foundation under the Linux Foundation."